`federation_rule_id` tells the Workload Identity Federation token exchange which federation rule (`fdrl_...`) to evaluate. If that rule does not exist, has been archived, or is one the JWT is not authorized for, Anthropic returns a single `401 authentication_error` for all three cases, which prevents enumeration. To resolve it, check the ID in the Claude Console and make sure the rule is not archived. When the 401 has no corresponding entry in the Console's authentication history, the ID most likely was not recognized.